The history-editing check concerns edits to earlier turns of a conversation, and its enforcement scope is decided per model. Claude Fable 5.2 and Claude Mythos 5.2 enforce it for every account. Claude Mythos 5.1 enforces it by default on the Claude API, Vertex and Foundry. On Claude Fable 5.1, editing earlier turns invalidates thinking blocks, a behavior called "preserved thinking", and edited history might or might not get a 400.